Developers building on the Zoom Video SDK ask the same questions repeatedly, about matters such as signatures, the order of API calls and video rendering. A checklist of these recurring questions ships with the Zoom plugin for Claude, found under `partner-built/zoom-plugin` in the anthropics/knowledge-work-plugins repository on GitHub. That checklist belongs to the plugin's video-sdk skill, and its title is "Forum-Derived Top Questions (Video SDK)".